A federation issuer is the record, registered with Anthropic, that describes a Microsoft Entra tenant for Workload Identity Federation. Its `issuer_url` has to equal the `iss` claim of the presented Entra token exactly, or the exchange for a Claude API access token fails. For v2.0 tokens the value is `https://login.microsoftonline.com/<TENANT_ID>/v2.0`, as in this issuer for Entra Workload Identity on Azure Kubernetes Service:

```json
{
  "name": "azure-prod-tenant",
  "issuer_url": "https://login.microsoftonline.com/<TENANT_ID>/v2.0",
  "jwks": { "type": "discovery" },
  "max_jwt_lifetime_seconds": 7500
}
```